A translation bureau's queue collects file IDs from Claude projects in the morning and downloads them in the afternoon. A glossary file that translators are still editing comes back 404, and the queue marks it as removed.

The file probably still exists. For a project in the new projects experience (one ongoing conversation that Claude coordinates, flagged by `is_coordinated` being `true`), every save gives the file a new ID. The Claude Compliance API then answers 404 for the previous ID, and that 404 doesn't mean the file is gone.

On such a response, the queue should call List project attachments again, at `GET https://api.anthropic.com/v1/compliance/apps/projects/{project_id}/attachments`, pick up the current ID, and retry the download with it. The endpoint is for Claude Enterprise organizations and needs a Compliance Access Key with the `read:compliance_user_data` scope.